**Orientation for new Safety Case reviewers**

You have been named a reviewer for our Enterprise Frontier Safeguards (EFS) deployment on Claude Platform on AWS. This page explains why the role exists and who handles the rest.

**Why the work is ours.** EFS uses customer-owned storage, which for us is an Amazon S3 bucket. That storage needs Anthropic Human Review turned off, and as a result people at our organization must review Safety Cases. The same storage choice can permanently turn on Access Transparency, the feature that records Anthropic personnel access to the data it covers.

**Who does the setup.** Your part begins afterward. A cloud admin runs a setup file from the Claude Console, and that file creates the bucket and a key and gives Anthropic access. An Organization Admin then works in the Claude Console to connect the bucket, turn on EFS for each workspace, and attach any key.

**What "we have access" means.** Getting access turns on the Compliance API for the organization. It doesn't turn EFS on for any workspace, so hearing that access was granted tells you nothing about which workspaces use EFS. Ask the Organization Admin for that. Nobody here can remove the organization's access directly; removal goes through our Anthropic account team.

**Which terms apply.** EFS is in beta and is available under our agreement with Anthropic. Examples of that agreement include the Internal use only terms, the Commercial Terms of Service (https://www.anthropic.com/legal/commercial-terms), and the Service Specific Terms (https://www.anthropic.com/legal/service-specific-terms).